`Anthropic\Lib\Attributes`, `Anthropic\Lib\Concerns` and `Anthropic\Lib\Contracts` are the three namespaces that hold the structured outputs building blocks of the Claude PHP SDK, used to define the JSON schema that Claude's response follows. The first contains the `Constrained` attribute, the second the `StructuredOutputModelTrait` trait, and the third `StructuredOutputModel`, which model classes implement.

```php
use Anthropic\Lib\Attributes\Constrained;
use Anthropic\Lib\Concerns\StructuredOutputModelTrait;
use Anthropic\Lib\Contracts\StructuredOutputModel;
```